A front-end engineer at a real-estate firm is adding live virtual tours to a React app and wants a sensible way to organize the video code in one component.

The React example in the Zoom plugin's session join pattern (anthropics/knowledge-work-plugins) offers a layout for the Zoom Video SDK. It defines a `VideoSession` component whose props are the session `topic`, the JWT `signature` and the `userName`:

```typescript
import ZoomVideo, { VideoClient, Stream, VideoQuality } from '@zoom/videosdk';

interface Props {
  topic: string;
  signature: string;
  userName: string;
}
```

The work is split into four `useEffect` hooks. The first initializes the SDK, the second joins the session, the third sets up event listeners, and the fourth starts the user's own video. Later hooks return early until what they need, such as the client or the media stream, is in state.